A team that wants to use a large language model in the cloud at Cox Communications starts from a default choice, and it departs from that default only when there is a specific reason to do so. According to Eric Pace, the cable provider's Head of AI, the default is Anthropic, accessed through Amazon Bedrock on AWS infrastructure. Pace said the alignment of values between the two companies made this easy.